**A plugin I installed added skills I don't use. How do I get rid of them in Claude Code?**

Skills that a plugin provides are removed through the plugin itself: disable it or uninstall it. You can do that from the `/plugin` menu, or uninstall with a command:

```
/plugin uninstall <plugin-name>@<marketplace-name>
```

Fill in the plugin's name and the name of the marketplace it came from. Claude Code unloads the plugin's skills when the change applies or when you restart, so a skill that is still listed immediately afterward will be gone after a restart.